**I'm new to this. My app loads a few files and some saved memory into the chat. Can all of it go in a user message?**

Only some of it. When you add file content to a Claude API conversation, decide placement by whether your user expects Claude to trust the text.

A file the user expects Claude to follow, such as instructions they wrote for the task, can go in a user message. Text the user would not expect Claude to trust belongs only in a `tool_result`, the block that returns a tool's output to the model. Files that other people can edit fall into that second group, and so does stored memory. For your app, the user's own instruction file may be a user message, while the saved memory and any shared, editable files arrive as tool results.